**Marking the pre-edit state of files in TypeScript (Claude Agent SDK)**

An agent's tracked edits can be rolled back to the point where your prompt began, provided your code recorded that point. File checkpointing identifies it by the first user message's UUID, which this loop keeps in `checkpointId`:

```typescript
const response = query({
  prompt: "Refactor the authentication module",
  options: {
    enableFileCheckpointing: true,
    permissionMode: "acceptEdits" as const,
    extraArgs: { "replay-user-messages": null }
  }
});

let checkpointId: string | undefined;
for await (const message of response) {
  if (message.type === "user" && message.uuid && !checkpointId) {
    checkpointId = message.uuid;
  }
}
```

Checking `!checkpointId` means only the first match is stored. A user message that holds a tool result is not a valid checkpoint.